Code Mode in Claude Code is available on all seven providers: Claude subscription, Anthropic Console, Amazon Bedrock, Claude Platform on AWS, Google Cloud (Anthropic managed), Google Cloud (Google managed), and Microsoft Foundry. The same qualifier is attached on each of them. Code Mode is experimental, and requirements apply to using it.